**Q: Why does Zoom's SDK hand out YUV420 video instead of plain RGB? Seems like extra work for me.**

The Zoom plugin's Linux Video SDK guide, in Anthropic's knowledge-work-plugins repository, gives three reasons for YUV420, a format that stores brightness in one plane and color in two smaller ones. The first is efficiency: it takes 12 bits per pixel, compared with 24 for RGB. The second is that it is the standard used by video codecs such as H.264, VP8 and VP9. The third concerns human vision, which is less sensitive to color than to brightness. The extra work is real, though, as the same guide says frames must be converted to RGB for rendering.